Asking Claude a question about a document on a Model Context Protocol (MCP) server requires one user message with two content entries: the document and the request. The request is an ordinary text block. The document is read by URI through a connected client (`mcpClient`) and converted by the Anthropic TypeScript SDK's beta helper `mcpResourceToContent()`, from `@anthropic-ai/sdk/helpers/beta/mcp`. Expect an `UnsupportedMCPValueError` from the conversion when the value, for example its MIME type, is one the Claude API can't take.

```typescript
const resource = await mcpClient.readResource({ uri: "file:///path/to/doc.txt" });
const response = await anthropic.beta.messages.create({
  model: "claude-opus-5-6",
  max_tokens: 1024,
  messages: [
    {
      role: "user",
      content: [
        mcpResourceToContent(resource),
        { type: "text", text: "List the main points of this document" }
      ]
    }
  ]
});
console.log(response.content);
```